**Q: My `deploy` function already catches exceptions and returns `is_error`. Failure handling done, right? This is the Claude Managed Agents async tools client in Python.**

That covers one failure: the deploy itself going wrong. The error result matters, since a call stays open until it has a result, but an application built on the tutorial client has more to handle. A stream that ends early is one such case. The client learns about tool calls and the end of the turn from this loop:

```python
with client.beta.sessions.events.stream(session_id) as stream:
    send_message("Deploy main to staging.")
    for event in stream:
        ...
```

The loop has branches for `agent.custom_tool_use`, `agent.message`, `session.status_idle` and `session.status_terminated`, and none for a stream that stops too soon. You add that handling when you adopt the client. Async tools, which let you message the agent while a custom tool runs, belong to the Managed Agents beta (`managed-agents-2026-04-01`).